Prompt cache read pricing is set per Claude model as a percentage of base input price. Eight models have rates below the 10% charged on Claude Opus 4.7, so that figure must not be carried over to them:

- **2.5%:** Claude Fable 5.2, Claude Mythos 5.2, Claude Fable 5.1, Claude Mythos 5.1
- **5%:** Claude Opus 5.6, Claude Opus 5.5, Claude Sonnet 5.6, Claude Sonnet 5.5